**Recognizing the older desktop control tool**

An agent loop that branches on `input.action` to decide which desktop operation to perform was written for the previous generation of computer use on the Claude API. Other signs are a tool entry named `computer` that states the display size in pixels and a request sent with beta `computer-use-2025-11-24`. Together they identify `computer_20251124`, which still functions, though only where the model and platform offer it. A sample entry:

```json
{"type": "computer_20251124", "name": "computer",
 "display_width_px": 1024, "display_height_px": 768}
```